# Worked example: one request builder, several Claude models, thinking off

A team calls several Claude models through the Claude API from one service and wants answers with no up-front thinking. Their first draft sends a single `thinking` value to every model. That fails, because the value that switches thinking off depends on the model.

**Step 1: check the model list.** The stable feature for turning off thinking supports `claude-opus-5`, `claude-sonnet-5-5`, `claude-sonnet-5`, `claude-haiku-5-5`, `claude-haiku-4-5-20251001`, `claude-opus-4-8`, `claude-opus-4-7`, `claude-opus-4-6`, `claude-sonnet-4-6` and `claude-opus-4-5-20251101`.

**Step 2: pick the value per model.** For Claude Opus 5 and Claude Haiku 5.5, the builder adds:

```json
{"thinking": {"type": "disabled"}, "output_config": {"effort": "high"}}
```

For Claude Sonnet 5.5, it adds a different type:

```json
{"thinking": {"type": "between_tools"}, "output_config": {"effort": "high"}}
```

All three models accept the off setting only when effort is `high` or lower, so the builder caps effort there.

**Step 3: keep `between_tools` on one branch.** No model other than Claude Sonnet 5.5 accepts it. If it reaches another model, the API replies with a 400 error: `"thinking.type.between_tools" is not supported for this model.` The builder must then send a thinking type that this model accepts.

**Step 4: handle models that cannot stop thinking.** The team adds another model and receives:

```text
"thinking.type.disabled" is not supported for this model. Use "thinking.type.adaptive" and to minimize thinking, set "output_config.effort" to "low".
```

This message marks a model that always thinks. Trying `"between_tools"` gains nothing, because the same message returns with that name in it. The builder omits `thinking` for this model and lowers effort, or routes the work to a model that can turn thinking off.